**`claude_security_knowledge_document_version_restored`**

The Claude Compliance API activity `claude_security_knowledge_document_version_restored` (object `ClaudeSecurityKnowledgeDocumentVersionRestored`) records that an earlier version of a Claude Security scan project's knowledge document, such as its threat model, was written back as the document's newest version. It is listed by `GET /v1/compliance/activities` and carries `actor`, `memory_id`, `restored_from_memory_version_id`, `scan_project_id` and `workspace_id`. An excerpt, leaving out `actor` and most optional fields:

```json
{
  "type": "claude_security_knowledge_document_version_restored",
  "memory_id": "mem_...",
  "restored_from_memory_version_id": "memver_...",
  "scan_project_id": "spj_...",
  "workspace_id": "wrkspc_..."
}
```